**Q: Claude loads my skill and then ignores parts of it. The file is long, and the key rules are near the end. Could that be the problem?**

It could be. Anthropic's "The Complete Guide to Building Skills for Claude" lists both verbose instructions and buried instructions among the common causes of a skill loading without Claude following it.

For verbosity, the guide says to keep instructions concise, use bullet points and numbered lists, and move detailed reference material to separate files.

For buried instructions, it says to put the critical ones at the top, mark them with `## Important` or `## Critical` headers, and repeat key points if needed. In your case, that means moving the rules at the end of SKILL.md up to the top.